**Claude Tag API: status and availability**

The Claude Tag API is the interface that Anthropic's Terraform provider calls to manage Claude's settings in Slack channels and workspaces. It is in beta, and its beta header is `experimental-claude-tag-2026-10-21`. Only Claude Enterprise organizations can use it. The restriction also covers Terraform, because the provider's `anthropic_beta_claude_tag_*` resources work by calling this API.